The buddy bundle installed by the m5-onboard skill (cwc-makers plugin, Anthropic's claude-plugins-official repository) ships only a `main.py` at `/flash/` and no replacement `boot.py`. The stock `boot.py` of the UIFlow firmware is therefore never touched, and no `boot_uiflow.py` backup exists to restore. Reverting means removing the bundle's `main.py` from the device REPL and resetting:

```python
os.remove('/flash/main.py')
machine.reset()
```

UIFlow's stock launcher takes over on the next boot. To start completely fresh, firmware included, re-run the skill without `--apps`.